Two people set up agents for a school timetabling tool: one through Python code, the other by clicking through the Amazon Bedrock console. Neither remembers choosing approval rules, and they want to know whether the two agents will treat tool calls alike.

Claude Managed Agents on Amazon Bedrock (beta) reports the answer. A toolset's permission policy decides whether its calls need approval. To see which policy a toolset got, read its `default_config.permission_policy` in the response when creating or updating the agent. Python uses that spelling, Java and PHP use `defaultConfig.permissionPolicy`, and C# and Go use `DefaultConfig.PermissionPolicy`.

The console-made agent needs its own check. The Amazon Bedrock console sets its own values, so the result for the agent made in code doesn't settle the question. Read the console's agent back and compare the same field on each toolset.